# Reference card: three transparency log responses and their formats

Anthropic's transparency log for Access Transparency is in beta and follows the C2SP tlog-tiles format. This card lists what three of its Compliance API endpoints take and return.

## Consistency proof (JSON)

`GET /v1/compliance/transparency_log/consistency?from={size}` proves that the latest log extends an earlier checkpoint, which is a signed commitment to the log's entries, that you hold.

- `from`: required integer, the held checkpoint's tree size. A value below 1 or above the latest checkpoint's tree size returns `400`.
- `organization_id`: optional string.

| Field | Content |
| --- | --- |
| `type` | The constant `transparency_log_consistency_proof` |
| `hashes` | Array of base64 strings, ordered as RFC 9162 defines |
| `checkpoint` | The latest signed checkpoint that the proof reaches, including its tree size |

## Hash tile (binary)

`GET /v1/compliance/transparency_log/tile/{level}/{index}` returns `application/octet-stream` made of SHA-256 hashes, 32 bytes each, placed end to end. A tlog-tiles client uses these tiles to compute proofs on its own. The path obeys the tlog-tiles grammar for `{level}` and `{index}`, with indexes like `x001/234` in large trees and `.p/{width}` appended for a tile that has not filled.

## Entry bundle (binary)

`GET /v1/compliance/transparency_log/tile/entries/{index}` also returns `application/octet-stream`, but the body is a run of leaf entries, each with a big-endian `uint16` length in front. Addressing, the partial form, caching and errors match hash tiles.

Tiles hold hashes, while bundles hold plaintext: the canonical bytes of each Access Transparency event. Because of that plaintext, the entire transparency log surface requires the same scope as the Activity Feed.